**Q: I already have memory switched on in Claude. Doesn't that mean Cowork knows everything about me and I can skip the setup?**

Not quite. With memory on, Claude does remember things from your conversations on its own, and that memory also applies in Claude Cowork tasks, on the condition that those tasks run remotely. It isn't the context that reliably follows you from task to task, though. That role belongs to two things you set up deliberately: global instructions, a standing brief applied to every Cowork session, and projects, workspaces for a stream of work where Claude builds memory from the conversations inside them. If something has to be known each time, put it in one of those two places.